A platform engineer is filling in an internal inventory and has to record which models her team's Claude Code sessions call. Nobody has set any model variables; the team only configured the project and region for Google Cloud's Agent Platform (formerly Vertex AI).

With no pinning variables set, Claude Code uses its built-in defaults for Agent Platform:

| Model type | Default value |
| :- | :- |
| Primary model | `claude-opus-5-6` |
| Small/fast model | `claude-sonnet-5-6` |

The small/fast model is the one used for background tasks such as generating session titles. She should note each machine's Claude Code version too. Before v2.1.332, both the `sonnet` alias and the small/fast model on Agent Platform were Sonnet 4.5, so an older install belongs in the inventory with that model.